An engineering firm's backup tool gathers every file identifier it finds in chats and projects, then downloads all of them through one path. Most downloads succeed, but a subset fails each night with HTTP 400.

The tool uses the Claude Compliance API file endpoints, `/v1/compliance/apps/chats/files/*`. They accept the IDs in a chat message's `files` array and the IDs of project files, `claude_proj_file_...` included. From a message's `generated_files` array they take only the `claude_file_...` form. A `claude_gen_file_...` ID is rejected with an `invalid_request_error`:

```text
Invalid claude_file_id format: 'claude_gen_file_01TbR8wAcCeFhJkLnPqStUvX'
```

To stop the failures, the tool should record which array each ID came from. Everything from `generated_files` goes to the generated-file endpoints, `/v1/compliance/apps/chats/generated-files/*`, which accept both forms for content and metadata. IDs from `files` and project file IDs can keep using the file endpoints.